**Q: Checking something before our standup. If a machine had a good day on average but is broken right now, the Claude for Manufacturing floor map still flags it as poor, yes?**

Yes. In the `daily-production-report` floor schematic, a machine that is currently down is always poor, whatever the day's OEE (overall equipment effectiveness). The good, watch and poor thresholds colour OEE only. They never recolour a down machine, a machine with no data or an unconfirmed mapping between a drawn machine and a data asset.

An ongoing outage has a null duration, so the schematic shows its start time, as in "down since 02:20". It never prints "down 0 min". The schematic shows the state as of the last export and is not live.